A maintenance supervisor has a press down at ten in the morning and asks why the figures he is seeing stop at last night. His plant feeds Anthropic's Claude for Manufacturing plugin through Tier 7 of the custom-connector skill's access ladder, the scheduled export contract, where data arrives as files on a schedule. The stated repercussion of landing on that tier is that freshness is capped by the export cadence: everything the plugin reports is as of the last drop. That limit is fine for the `daily-production-report` and `quote-build` skills. It is not fine for a live breakdown diagnosis, which is the supervisor's situation. For this reason the custom-connector skill tells Claude, when a plant lands on Tier 7, to say which skills degrade and by how much.